**Voice app: can words already spoken get taken back by a fallback?**

*We send Claude's streamed text straight to speech, so nothing can be unsaid. If the model refuses mid-sentence under server-side fallback (beta, Claude API), will the stream restart from scratch?*

It won't restart. The retry happens on the same stream, and nothing you already received is withdrawn. After a refusal partway through, the open block closes, a `fallback` block marks the handover, and the fallback model continues.

That `fallback` block is only a `content_block_start` and a `content_block_stop`, with no deltas between them, so it carries no streamed text for your speech pipeline.

One exception matters if you use structured outputs or strict tool use: a request with a schema might get no fallback at this point, leaving you with the refusal.